**My iOS app has called the Zoom Meeting SDK start path as host. Can I put the host controls on screen immediately?**

Not yet, according to the iOS Join/Start Pattern example in the Zoom plugin for Claude (`partner-built/zoom-plugin` in the `anthropics/knowledge-work-plugins` repository). Its third and last step for starting a meeting as host reads: "Validate host-only feature permissions before showing controls."

The full host sequence runs like this. First, the backend provides the host's `ZAK` and a role-aware signature. Second, the app calls the start path with the host token. Third, the app checks the permissions for host-only features, and the controls are shown after that check.